Among the example topics in the data-explorer template of Claude Code's Playground plugin are a regex builder, a cron schedule builder and a GraphQL query builder. For the regex builder, the template names sample strings, match groups and live highlight. For the cron schedule builder, it names a visual timeline, interval and day toggles. For the GraphQL query builder, it names type selection, a field picker and nested resolvers. Each would be a playground, a self-contained interactive HTML file.